Anthropic's Enterprise AI Transformation Guide says user resistance and adoption gaps in AI pilots emerge when team members feel threatened by AI or find new workflows disruptive. Its remedies are early involvement in pilot design, hands-on training that builds confidence rather than just explaining features, and celebrating early adopters who become internal advocates. When a team member discovers a better way to use the technology, the guide advises amplifying that insight across the organization.